**Q: I want to ask Claude for party ideas for my nephew without it drawing on what it remembers about me, and I don't need the chat added to its memory either. Can I do that for just one conversation?**

Yes. Open the **+** menu and turn off **Memory**. That conversation with Claude then neither uses your memory nor adds to it, which covers both things you asked for.

Timing matters here: turn **Memory** off before you start the conversation. So the order is to open the **+** menu first, switch off **Memory**, and only then describe what you want from Claude.